**Retrospective: auditing a bug-fixing bot against five practices**

Picture a small Python bot that passes bug reports to `claude-opus-5-6` along with the text editor tool (`str_replace_based_edit_tool`, type `text_editor_20250728`) and applies the edits that come back. Its maintainers compared it with the five recommended practices for the tool: clear context in prompts, explicit file paths, backups before editing, careful handling of unique text replacement, and verification once Claude has changed something. Paths, backups and unique replacement were already covered, so two gaps remained.

**Gap one: context.** The default request was "Can you fix my code?", which identifies neither a file nor a problem. Clear context helps Claude find the right files and make appropriate changes, so the template was changed to produce requests like "There's a syntax error in my primes.py file that prevents it from running. Can you fix it?"

**Gap two: verification.** Nothing ran after an edit. The recommended follow-up is to run tests or otherwise confirm that the code works as expected, and the team began with a syntax check based on `ast.parse`:

```python
def verify_changes(file_path):
    """Run tests or checks after making changes."""
    try:
        if file_path.endswith(".py"):
            with open(file_path, "rb") as f:
                ast.parse(f.read(), file_path)
            return "Syntax check passed"
        return "No checks defined for this file type"
    except (OSError, SyntaxError, ValueError) as e:
        return f"Verification failed: {e}"
```

A repaired `primes.py` yields "Syntax check passed". An edited `README.md` yields "No checks defined for this file type", which means that nothing was checked. If the `.py` file cannot be opened or parsed, the caught `OSError`, `SyntaxError` or `ValueError` appears after "Verification failed: ".